Skills extend what Claude can do in the Code tab of the Claude Desktop app, which is where Claude Code runs in that app. Claude loads a skill automatically when it is relevant to the work, so no command is required. A user can also invoke one directly. Typing `/` in the prompt box shows what is available, and clicking the **+** button and selecting **Slash commands** opens the same list for browsing.